`claude-fable-5-2` is the model ID of Claude Fable 5.2, and new Ruby code that calls it should include the server-side `fallbacks` parameter by default. A fallback is another model named to take over a refused request. The feature is in beta and opt-in: it needs the beta header `server-side-fallback-2026-07-01` and the beta messages call, and a refused request with no fallback simply stops. Providers without server-side support use SDK-side retries instead.

```ruby
response = client.beta.messages.create(
  model: :"claude-fable-5-2",
  max_tokens: 16000,
  fallbacks: [{model: "claude-opus-4-8"}],
  messages: [{ role: "user", content: "Review this pull request description" }],
  betas: ["server-side-fallback-2026-07-01"]
)
```